Stating the end result, as in "Make the titles across the deck parallel and under eight words each," works better than dictating each step, because Claude can work out the steps itself. Highlighting a passage, a range of cells, or a slide beforehand shows Claude which portion of the file is meant. These two habits are the recommended way to prompt Claude for Google Workspace, the beta extension for Docs, Sheets, and Slides.